Two product designers share a group DM with Claude in Slack, and one of them, Wen, also chats with Claude privately. She wants a different model for a brainstorm without disturbing anyone else's conversations, and isn't sure how far her request will reach.

In Claude Tag, the reach follows where she asks. A switch requested in her one-to-one direct message affects only that conversation. In the group DM, it affects the thread in which she makes the request. In both places the request is the same plain-language message she would use in a channel thread, for example `@Claude switch to Claude Opus 5.5 for the rest of this thread.` Claude Tag is available on Team and Enterprise plans.